**Distinguishing billing refusals in TypeScript**

TypeScript code that uses the Anthropic SDK with linked billing (Claude Platform OAuth beta) can't identify a refusal from the caught class alone, since outside Go each class spans all errors of its HTTP status. Catch `PaymentRequiredError` for status `402` and `PermissionDeniedError` for status `403`, then branch on the code. Streaming code needs extra care, because `linked_organization_billing_unavailable` may also show up within a streamed reply. The property holding the code is `errorCode` in TypeScript, corresponding to the SDK's `error_code`.